**Delete it or convert it: sorting history rewrites**

Before repairing code that rewrites earlier turns of a Claude API conversation, ask whether anyone intended the rewrite. Models with preserved thinking, such as Claude Mythos 5.2, tie each `thinking` block to the history that produced it, so either kind of rewrite is costly. If the change was unintended, taking it out is the whole repair. If the product makes the change on purpose, it is expressed in a way that leaves sent content untouched, following the shapes found in Anthropic's agent products. These shapes are called append-only forms.